**What exactly goes in the request so stale thinking is dropped after pruning?**

*Computer use, model with preserved thinking, can't compact. Need the settings.*

Three things make the Claude API drop thinking blocks that screenshot pruning invalidated. Send the beta header `thinking-binding-controls-2026-08-01`, set `thinking.type` to `"adaptive"`, and set `thinking.block_binding.prefix_mismatch_behavior` to `"drop_block"`:

```json
{
  "thinking": {
    "type": "adaptive",
    "block_binding": {
      "prefix_mismatch_behavior": "drop_block"
    }
  }
}
```

Include the header and both settings on the first request whose history was pruned, then keep them on every request that follows. `"drop_block"` doesn't work with a `thinking.type` of `"disabled"` or `"between_tools"`; with those you remove the blocks yourself. Claude carries on without the dropped reasoning, which can cost more output tokens.